The `*` character in `subject_prefix` is meant for one case in a Workload Identity Federation rule for Idira Secure Workload Access (SWA): a SPIFFE ID (the workload's identity) in which some part changes. Otherwise, `subject_prefix` should hold the complete SPIFFE ID, which limits the workloads that get Claude API access through the rule. A `match` block with a full Kubernetes ID looks like this:

```json
"match": {
  "subject_prefix": "spiffe://prod.example.com/k8s-nodegroup/ns/my-namespace/sa/my-service-account",
  "audience": "https://api.anthropic.com"
}
```